On a genealogy site, a generated biography tells the story of a great-grandfather's emigration, then tells it again in different words. It happens rarely, and only when `claude-opus-4-8` refused partway and a second model completed the piece.

The site uses Resumable Messages, which is in beta under the `resumption-2026-10-08` header, and it prints every text block in the `assistant` message. After a takeover, that message holds the refusing model's complete blocks, a `fallback` block marking the switch, and the other model's output. Text from the refused output reaches the other model only if a tool result follows it. The emigration passage had none, so it was started again after the `fallback` block and now appears on both sides of it.

The page renderer should omit the first copy. The developer must not delete that copy from `messages`. Text that a tool result follows is not restarted and can stay visible.